**Code review: reading headers without losing the typed message (Anthropic C# SDK)**

The change under review needed the status code and headers of a Claude API call, and the submitted line was:

```csharp
var message = await client.Messages.Create(parameters);
```

*Comment 1.* This returns the deserialized `Message`. For HTTP details, prefix the call with `WithRawResponse`, which the Anthropic C# SDK allows on any HTTP method call of a client or service. The result has `StatusCode` and `Headers`, plus `RawMessage` if you want the `HttpResponseMessage` itself.

*Comment 2.* Going raw doesn't cost you the typed object. For a non-streaming response, `Deserialize()` produces the C# instance:

```csharp
var response = await client.WithRawResponse.Messages.Create(parameters);
var statusCode = response.StatusCode;
var headers = response.Headers;
Message deserialized = await response.Deserialize();
Console.WriteLine(deserialized);
```

*Comment 3.* If this endpoint later switches to streaming, the conversion step changes. A raw streaming response is turned into an `IAsyncEnumerable` by `Enumerate()`, which you consume with `await foreach`:

```csharp
var response = await client.WithRawResponse.Messages.CreateStreaming(parameters);
await foreach (var item in response.Enumerate())
{
    Console.WriteLine(item);
}
```

*Comment 4.* The pull request description says the longer-term goal is to log requests and asks which client setting turns logging on. No such setting exists in the C# SDK. The supported route is a middleware: build it with `Handler.Create()` and assign it in `Handlers` at the point where the client is created. Keep `WithRawResponse` for places where the calling code has to inspect a particular response.